**Reference: NumbersGame MCP tool names grouped by job**

NumbersGame MCP lets Claude work with QuickBooks Online and Xero ledgers. Its Claude marketplace listing names tools, the individual operations that Claude can call. The groups below sort tools that the listing includes, based on their names.

**Creating records.** Fifteen of the listed names begin with `create_`.

- Documents and money movements: `create_invoice`, `create_bill`, `create_estimate`, `create_credit_memo`, `create_journal_entry`, `create_payment`, `create_bill_payment`, `create_deposit` and `create_purchase`.
- People: `create_customer` and `create_employee`.
- Ledger structure: `create_account`, `create_class`, `create_department` and `create_item`.

These tools sit alongside the listing's broader description of writing back to the books, which says that the product both creates and updates invoices, bills, payments, journal entries, credit memos, estimates, purchase orders and sales receipts.

**Applying and converting.** Two tools apply credits: `apply_credit_memo` and `apply_vendor_credit`. A third, `convert_purchase_order_to_bill`, turns a purchase order into a bill.

**Bank transactions.** Three names refer to bank activity: `approve_bank_transactions`, `book_bank_transaction` and `bulk_book_bank_transactions`. The second is singular, and the third is the bulk name for booking.

**Other bulk work.** The prefix `bulk_` appears on two further tools, `bulk_assign_classification` and `bulk_create_transactions`, which makes three bulk tools in all when `bulk_book_bank_transactions` is counted.

**Reports.** The listing also includes `complete_report_run`.

A few similar names are easy to confuse. `create_payment` and `create_bill_payment` are separate tools, and so are `create_credit_memo`, which makes a credit memo, and `apply_credit_memo`, which applies one.